**I'm writing a thin wrapper around the Claude API's user profile deletion, and I had `anthropic-version` marked as mandatory. Is that right, and are there other headers I should expose?**

For Delete User Profile (`DELETE /v1/user_profiles/{user_profile_id}`), `anthropic-version` is optional, so your wrapper doesn't need to mark it mandatory. The endpoint accepts two header parameters, `anthropic-version` and `anthropic-workspace-id`, and both are optional strings. A version header looks like `anthropic-version: 2026-10-21`. The workspace header appears, for example, in requests on Claude Platform on AWS, written as `anthropic-workspace-id: $ANTHROPIC_AWS_WORKSPACE_ID`. Authentication credentials travel alongside these, such as `Authorization: Bearer $ANTHROPIC_API_KEY` when calling `api.anthropic.com`.